**Q: Claude apps gateway is deployed on AWS and healthy, but our developers can't get to it when they run `/login` in Claude Code. Is there a step left?**

Yes, one remains on the client side. Developers can't reach the gateway from `/login` until the gateway URL is on their machines, and an administrator puts it there through managed settings.

Deploy the gateway's full managed settings snippet to each device via MDM (mobile device management). It includes these three settings:

- `forceLoginMethod`
- `forceLoginGatewayUrl`
- the `parentSettingsBehavior: "merge"` opt-in

This step follows either compute track, ECS Fargate or EKS.